Knitters paste a pattern into a conversion site and get it rewritten for a different yarn weight. Only the finished pattern belongs in the downloadable file, while Claude's reasoning about stitch counts should go in a side panel. The developer has to sort incoming fragments into those two destinations.

When a Claude API request sets `display` to `"summarized"` in `thinking`, fragments arrive in `content_block_delta` events, and each delta declares its type. A `thinking_delta` holds a piece of the thinking summary in `delta.thinking`. A `text_delta` holds a piece of the answer in `delta.text`. In the Python SDK, inside `with client.messages.stream(...) as stream:` on a model such as `claude-opus-5-6`:

```python
side_panel, pattern = [], []
for event in stream:
    if event.type == "content_block_delta":
        delta = event.delta
        if delta.type == "thinking_delta":
            side_panel.append(delta.thinking)
        elif delta.type == "text_delta":
            pattern.append(delta.text)
```

`side_panel` may end up empty, because Claude can skip thinking on a request.